**Who holds the key that decrypts session requests**

Decrypting a Claude Code session's requests takes the key of an interception certificate authority (CA). Sessions receive that CA's certificate but not its key. The part that has the key also has a key identifying it to Anthropic, called the Agent Proxy key, plus whatever secrets you keep on its machine, and it sees the starting secret of a runner (the pod, VM, or container that takes a session). That part is the self-hosted Agent Proxy.